Suppose three teammates need to try your Sign in with Claude integration (beta) before it's published. Collect the email address that each of them uses for their Claude account, then open the OAuth app in the Claude Console. Enter the addresses one by one, clicking **Add** after each, and finish with **Save changes**. All of this happens under **Test users** on the app's **Settings** tab. Each address has to match the account's address exactly, although letter case is ignored.